"What to hand back" is the report skeleton of the latency-optimization guide for Claude API workloads, and the report of a measured search (many changes weighed on an eval) follows it. The search fills two slots in its own way. Under the results goes a plot or table of every configuration, each configuration being one combination of model, effort and thinking. The slot for what was tried is taken by the options table, which has one row per lever looked at.